Mei uses vim-style editing in Claude Code and wants to resend a prompt from a few minutes ago. She assumes the movement keys only work inside the current draft, so she switches modes each time or retypes the request.

In the NORMAL mode of Claude Code's vim editor mode, those keys do double duty. `j` and `k` ordinarily move the cursor down and up. When the cursor is at the beginning or end of the input and can't move further, `j`/`k` and `↑`/`↓` navigate command history instead. This also explains why an older prompt may appear when she presses `k` once too often at the top of a draft.

The left arrow has its own edge behavior: `←` on an empty prompt opens agent view, from NORMAL mode as well as INSERT mode.